A logistics startup has a hand-written HTTP wrapper that calls the first-party Claude API to summarize shipment notes. Finance now wants Claude usage billed through AWS, and the developer fears rewriting every call in a new request format.

Claude Platform on AWS avoids that rewrite, because it serves the same API endpoints (`/v1/{endpoint}`) as the first-party Claude API. Three things change in the wrapper:

1. **Base URL:** the hostname becomes `aws-external-anthropic.{region}.api.aws`, with the AWS region filled in.
2. **Authentication:** requests use AWS's layer, either SigV4 request signing or an API key sent as `Authorization: Bearer`.
3. **Workspace header:** `anthropic-workspace-id` identifies which workspace the request targets.

If the developer would rather retire the wrapper, the Python SDK's `AnthropicAWS` client (in beta) takes care of SigV4 signing, building the base URL from the region, and sending the workspace header.